The e-commerce director of a camping retailer lists what customers keep emailing about: which stove is better, where their order is, how returns work. She asks her team whether one in-app assistant could cover all of it, and what they would need to build.

The shopping agent in the `anthropics/commerce-agents` repository covers that range. It searches, compares, plans, fills the cart, answers order and policy questions, and remembers what a customer tells it. Its five flows are defined as the skills in `shopping-agent/skills/`.

Her team's part is the connection to the store's data. A deployment implements `StorefrontBackend`, defined in `shopping-agent/core/shopping_agent/backend.py`, over its own catalog, cart, order and policy systems. The agent's `checkout` renders the cart for the host application to complete; it places no order itself.